Amara maintains a Python service where Claude reads product labels from photos. Her loop passes every tool request straight to the crop function, since that is the only tool she defined. She plans to add more tools, and she worries about a request that names something she never built.

The Claude Cookbook's manual Messages API loop dispatches on `block.name`, routing each name to its handler. An unknown name gets a `tool_result` marked as an error:

```python
if block.name != "zoom":
    tool_results.append(
        {
            "type": "tool_result",
            "tool_use_id": block.id,
            "content": f"Unknown tool: {block.name}",
            "is_error": True,
        }
    )
    continue
```

`block` is one `tool_use` block from the response, and `tool_results` goes back to Claude in a user message. Because the error reaches the conversation, a model that hallucinated a tool can recover. When Amara adds tools, this is the spot where each new name gets its route.